**We're about to restrict our Claude Platform organization by IP. Which parts of the Console and the Claude API does that touch? We also have services that authenticate without API keys.**

In a Claude Platform organization, the IP allowlist (beta) restricts access to the Claude Console UI, and it applies to these Claude API endpoints:

- Messages
- Message Batches
- Token counting
- Models
- Files
- Skills

Your keyless services are included if they use Workload Identity Federation, which issues short-lived tokens in place of keys. The check on these endpoints applies to a request made with an API key and equally to one made with a Workload Identity Federation token, so list the public addresses of both kinds of callers.